Running JavaScript in the context of the current page is possible in Anthropic's Browser Automation Demo (`browser-use-demo` in claude-quickstarts) by passing the code as text, which is required, to `execute_js`. Two related actions work from an element reference, or ref. Bringing an element into view needs only that ref and uses `scroll_to`. Setting a form element's value directly needs both the ref and the value, and uses `form_input`.